Set Workspace Rate Limits works in two stages in Claude Platform's Rate Limits API: it validates the full request, then applies the `limits` entries one at a time. The second stage isn't atomic, so a failure there returns an error while the earlier entries remain applied. Sending the same request again is safe, because every entry sets or clears an absolute value. One caution applies: the resend replaces any change that someone else made in between to the limiter types it names. Claude Platform on AWS doesn't include this capability.